**Fixed tool overhead by model: `any` or `tool`**

Every request from a lost-and-found service sets `tool_choice` to `tool` for its item-logging function, and the developer's estimates run low. She copied counts meant for `auto`.

With at least one tool, the Claude API adds a billed system prompt that enables tool use. For `any` or `tool`, it measures:

| Claude models | Tokens |
| --- | --- |
| Opus 4.1, Opus 4, Sonnet 4 | 315 |
| Opus 5, Haiku 5.5 | 406 |
| Opus 4.8 | 410 |
| Sonnet 5 | 474 |
| Opus 4.5, Sonnet 4.5, Haiku 4.5 | 588 |
| Opus 4.6, Sonnet 4.6 | 589 |
| Opus 4.7 | 804 |

Opus 5.6, Opus 5.5, Sonnet 5.6 and Sonnet 5.5 have no listed `any`/`tool` count. Opus 4.1, Opus 4, Sonnet 4 and Sonnet 4.5 are retired, except on certain cloud platforms.